**Fields removed from beta user profiles in Java SDK 3.18.0**

`trust_grants`, `external_id` and `external_user_onboarded_at` were removed from beta user profiles in version 3.18.0 (2026-12-07) of the Anthropic Java SDK, and the type of `trust_grants` was removed with them. Each field has a replacement:

| Removed | Use instead |
|---|---|
| `trust_grants` | `programs` |
| `external_id` | `external_user_details.reference_id` |
| `external_user_onboarded_at` | `external_user_details.onboarded_at` |